At 400-600 credits per run, a wrong Seedance reference-to-video (R2V) render is the expensive mistake: it has to be run again, for 2x the original cost. Errors found earlier are much cheaper. Bad framing or composition spotted in a 12-48 credit Nano Banana edit saves 50× downstream, while a wrong duration or resolution noticed in the zero-cost plan summary (Gate 1) saves 100%. These figures make up the cost-asymmetry summary of the QuickDesign skill, kept in the anthropics/claude-plugins-community repository.